A brewery's tasting-room app has a new agent that should write a Monday recap of which kegs sold fastest. It is Wednesday, and the developer wants proof that the setup works without waiting five days.

Claude Managed Agents (beta, header `managed-agents-2026-04-01`) handles this with a manual run. The recap job is a scheduled deployment, which lets an agent start sessions by itself on a cron schedule. Its `run` endpoint skips the wait: it creates a session immediately, outside the schedule, so the developer can test the deployment before committing to the cron timing. In the Python SDK:

```python
run = client.beta.deployments.run(deployment.id)
```

The call also writes a deployment run, the record kept for each attempt to start a session. That record has `trigger_context.type` set to `"manual"`, which distinguishes the Wednesday test from a scheduled run, whose type is `"schedule"`.